A ski resort's trip-planning chatbot goes almost silent over summer. Its developer wonders whether opening week can resume at last winter's volume, or whether the quiet months have left no room at all.

Neither is the case on the Claude API. The ramp limit, which caps how fast token usage on a model can grow, equals the organization's highest per-minute usage of that model in the recent past plus a step. After a period of lower usage it comes back down, so last winter's level can't be assumed. It never drops below a starting amount, even if the model hasn't been used recently.

As successful usage grows, the limit climbs, allowing up to one step above the peak each minute, and it stops rising at the rate limit. Build opening-week traffic up gradually.